A florist network's delivery-route helper runs on several machines. On some the developer rebuilt the containers; on others they only copied in the renewed certificate files. Is it safe to test yet?

On Docker Compose, a Claude Enterprise MCP tunnel whose supplied server certificate was renewed from a new certificate authority (CA) is ready for the tool-call test only when each host meets one of two conditions:

- Its containers were created again after the new files were copied.
- Its proxy log shows `TLS certificate reloaded` with a time later than the copy.

For the copy-only machines, run this in the deployment directory:

```bash
docker compose logs --since 1h mcp-proxy
```

Compare the line's time with the copy: an earlier reload doesn't qualify, and neither does a rebuild done before the files arrived. Go through every host before continuing.